When a school library's cataloging tool added Amazon Bedrock support, its developer wrote a helper that put `anthropic.` in front of the model name for every cloud. That rule is too broad for Claude Haiku 5.5, because Amazon Bedrock alone uses a prefixed ID, and it has two forms.

A lookup table in the tool's own Python code gets each platform right:

```python
HAIKU_5_5_IDS = {
    "Claude API": "claude-haiku-5-5",
    "Amazon Bedrock": "anthropic.claude-haiku-5-5",
    "Amazon Bedrock (bedrock-runtime)": "global.anthropic.claude-haiku-5-5",
    "Microsoft Foundry": "claude-haiku-5-5",
    "Claude Platform on AWS": "claude-haiku-5-5",
    "Google Cloud (Google managed)": "claude-haiku-5-5",
    "Google Cloud (Anthropic managed)": "claude-haiku-5-5",
}
```

Claude Platform on AWS is the easy one to get wrong: despite the AWS name, it takes the plain `claude-haiku-5-5`. Microsoft Foundry does too, as do both offerings of Claude Models on Google Cloud.